The setup notes for a pet-name generator carried a reminder: after creating a prompt in the Claude Console, change the temperature from 0 to 1 by hand, because the production code leaves temperature unset and gets the API default. A new teammate created a prompt in March 2025 and found the value already at 1.

The reminder had gone out of date. On February 24, 2025, Anthropic changed the Console's default temperature for new prompts from 0 to 1, for consistency with the default temperature in the Claude API. A prompt created after that date started with the same temperature as an API request that didn't specify one.

The change left existing saved prompts untouched. Prompts that the pet-name team had saved earlier kept their stored values, so those were the ones still worth checking.